Before adding anything new to her Claude setup, Priya, an office manager who arranges travel for a small architecture firm, likes to know exactly what it can do. A colleague suggested a car rental add-on, and she wants to see which actions it offers.

She finds the answer on the Turo listing in the Claude marketplace at claude.com/marketplace/plugins/turo. Turo is a plugin for searching Turo car rentals, and its page has a "Tools" heading that shows the tools the plugin comes with. Exactly one tool is named there:

```
search_vehicles
```

The name matches the plugin's stated purpose, which is to search Turo's inventory of cars offered by its community of hosts. Priya can tell her colleague that the Turo listing names `search_vehicles` as its single tool.